# Calendar, mail and chat in the business-pulse skill

The business-pulse skill is part of Anthropic's Small Business plugin, published in the GitHub repository anthropics/knowledge-work-plugins. It produces a report called the pulse and maps each section of that report to the MCP tool that supplies it. Three sections draw on the owner's schedule and messages.

**Commitments** comes from Google Calendar through `list_events`. One view is filtered to the current week and surfaces meetings with customers, deadlines and important holds. A second view looks ahead over the next 7 days and highlights anything that involves external parties.

**Watch List** comes from Gmail or Microsoft 365 through `search_threads`, using three searches. Urgent threads are found with `is:important OR is:starred` over the last 7 days. Customer escalations are found with terms like "escalation," "complaint," "cancel," "refund" and "urgent," also over the last 7 days. Time-sensitive requests combine `is:unread` with keywords like "deadline," "ASAP" and "today."

Gmail authentication can be flaky, so the skill has a fallback for it. When the Gmail call errors, Claude is to drop the Watch List without comment, write "Gmail unavailable" in the appendix, and leave the error out of the body of the pulse.

**Internal Signals** covers team chat. If Slack is connected, Claude searches it for urgent threads, meaning those with @mentions or urgency signals in channels relevant to the owner, and for action items, meaning messages directed at the owner or tagged for follow-up. RingEx Chat, if connected, fills the same role through `read_team_chat`, looking for escalation keywords and threads that need the owner. That connector supplies chat only and holds no call data.